**Q: One of our Bedrock deployments lives in AWS GovCloud. Can we turn on Resumable Messages there if we call InvokeModel?**

No. Resumable Messages is not available in AWS GovCloud, either on Amazon Bedrock or on Amazon Bedrock (bedrock-runtime), and choosing InvokeModel doesn't change that.

The InvokeModel rule is a separate restriction. On bedrock-runtime, Resumable Messages works through InvokeModel only, and Converse doesn't support it. A bedrock-runtime deployment therefore needs two things to use the feature: it has to be outside AWS GovCloud, and it has to call Claude through InvokeModel. On both Bedrock options the feature is in beta.